The Zoho Desk MCP connector, which lets AI assistants access and manage customer support data using natural language, provides four tools according to its listing on the Claude marketplace. All four names begin with the prefix `ZohoMCP_`:

```
ZohoMCP_executeTool
ZohoMCP_getFeatures
ZohoMCP_getSchema
ZohoMCP_listTools
```

These are the only tools that the Zoho Desk listing at claude.com/marketplace/plugins/zohodesk names.